Ines has a bedtime-story generator built on Claude and a release to approve. The last time she asked a colleague for help with quality, she received a slide deck on testing theory. It was interesting, and it gave her nothing she could execute before shipping.

`/claude-api build-eval` is aimed at the thing she was missing. Its goal is a runnable eval, meaning example inputs, a way to run her app against each of them, and a way to grade each output. Two standards apply to the result: Ines should trust it, and it should be good enough to base deploy decisions on. A document about evals is explicitly not the deliverable.

She runs the command, answers its interview questions, and approves the inputs and the grading method. What she ends up with is something she runs against the story generator before deciding whether a change ships.